Needing Claude in any AWS commercial region points toward one of the two AWS offerings. Amazon Bedrock runs in the regions shown on the Amazon Bedrock regions list and involves no Anthropic organization. The other offering spans all AWS commercial regions and provisions a new Anthropic organization when you sign up. It can't take over an existing Anthropic organization by conversion. That offering is Claude Platform on AWS, which Anthropic operates.